**`message_start` and `message_delta` as carriers of dropped-thinking reports**

`message_start` is the Claude API streaming event whose `message` holds `input_transformations`, the array listing thinking blocks that were dropped or let through despite being invalid. The array requires the beta header `thinking-binding-controls-2026-08-01` and a model that supports thinking. There is one exception to relying on `message_start`: after a mid-stream fallback, the final `message_delta` event carries the `input_transformations` that counts.